A technical writer is making a cheat sheet for triaging cards without a mouse and must note which keys apply on which screen. The keyboard shortcuts reference in the Canopy build plan lists them by context. Canopy is the JIRA-like app specified in `prompts/canopy/BUILD_PLAN.md` in Anthropic's archived repository anthropics/riv2025-long-horizon-coding-agent-demo.

On the board, arrow keys navigate cards, Enter opens the issue detail, Space selects a card, M assigns the issue to me, T changes its type and P changes its priority. For issue detail, the reference lists Escape to close the panel, E to edit the summary, A to change the assignee, L to change labels, C to add a comment and Cmd+Enter to save and close. The cheat sheet should note that C is also the global shortcut for creating an issue when not in an input.